**A résumé screener's old JSON setting is refused**

A recruiting tool written in PHP turns résumés into JSON records. It was built on Claude Sonnet 4.5 and passes its schema in the `output_format` parameter. On Claude Sonnet 5.6, the same call returns a 400 error.

`output_format` is deprecated. Claude Sonnet 5.6 returns a 400 error for it unless the request carries the `structured-outputs-2025-11-13` beta header. The fix is to move the value to `output_config.format`, the setting for structured outputs. SDK spellings differ:

- Java and PHP: `outputConfig.format`
- Ruby: `output_config.format_`
- C# and Go: `OutputConfig.Format`

The recruiting tool therefore sets `outputConfig.format`. This breaking change concerns code coming from Claude Sonnet 4.5 or Claude Haiku 4.5. While moving the schema, remove keywords that aren't part of JSON Schema, since most return a 400 error on Claude Sonnet 5.6.